**My older code uses `code_execution_20250522`. Is that still the only version of Claude's code execution tool?**

It is one of four. The `tools` array in the Claude Messages API accepts these versioned `type` values for the code execution tool: `code_execution_20250522`, `code_execution_20250825`, `code_execution_20260120` and `code_execution_20260521`. The version goes in `type`, while `name` is always `"code_execution"` no matter which one you choose. For example:

```json
"tools": [
  { "type": "code_execution_20260521", "name": "code_execution" }
]
```

In the tool definition, switching versions means changing `type` and leaving `name` alone. The versions differ in features, and the code execution tool guide explains what each one adds.